Claude Managed Agents sessions show up in a Safety Case under Enterprise Frontier Safeguards (beta) as an ID: the flagged message's Transcript carries the session's ID in place of the prompt and response. To investigate:

1. Take the session ID from the Transcript file, or read the message through the Safety Cases API (beta, select platforms).
2. List the session's events, using a Developer API key that can view sessions in the Safety Case's workspace.
3. For a session with threads, list the events of each thread as well.